Among Claude API latency levers, limits, retries and hedges deal with p99, the slowest tasks. Levers such as effort, model selection and thinking off shorten the typical task and its p90 but leave that tail unbounded. A stop, meaning a limit enforced by the code or the API, rarely moves p50 or p90 when it sits above what healthy tasks need, so it is judged on the worst case.